A backend engineer at a logistics firm keeps a spreadsheet that maps each stored agent note to its location, such as `/routes/north.md`. Every time someone reorganizes the locations, his references go stale.

In the Claude API's memory stores (beta), he should record the memory's ID instead. A memory, represented as the `BetaManagedAgentsMemory` object, is a text document at a path inside a memory store. The path says where the document currently sits, but the ID (`mem_...`) is what the API takes when a memory is retrieved, updated or deleted. That ID does not change when the path does.

So if a colleague moves `/routes/north.md` to `/archive/north.md`, the same ID still reaches the document. An update continues to go to `POST /v1/memory_stores/{memory_store_id}/memories/{memory_id}` with the `memory_id` he saved before the move.